Logging on a Claude Code self-hosted runner runs at `info` unless you change it, and `debug` is the only other level. Switching has to happen on the command line, by starting the runner with `--log-level debug`, since no environment variable controls the level. Self-hosted environments, in which runners execute Claude Code cloud sessions on an organization's hosts, are offered as a public beta to Team and Enterprise plans.